# When every setting in a Claude Code managed settings document stops applying

An organization's managed settings document for Claude Code has to parse as a JSON object. If it doesn't, Claude Code applies nothing from it, and all of the settings inside are out of effect. Either correcting the document or deleting it resolves the problem. The configuration warning to look for is `Managed settings document could not be parsed as a JSON object; none of its settings are in effect. Fix or remove it.`